Continuing from a shortened prompt after the Claude Messages API has summarized a conversation requires returning that summary on subsequent requests. The Python SDK loop below stores each full response content as the assistant turn before adding the next user message. Under beta threshold compaction, which summarizes at a token threshold, that step passes the required `compaction` block back.

```python
client = anthropic.Anthropic()
messages = []

for text in ["Help me build a website", "Now add error handling"]:
    messages.append({"role": "user", "content": text})
    response = client.beta.messages.create(
        betas=["compact-2026-01-12"],
        model="claude-opus-5-6",
        max_tokens=16000,
        messages=messages,
        context_management={"edits": [{"type": "compact_20260112"}]},
    )
    messages.append({"role": "assistant", "content": response.content})
```